**Preparing a saved scANVI model to accept new cells**

To integrate unannotated query cells into a scANVI reference model already saved on disk, four calls run in order: load the model from `reference_model/`, perform the "surgery" step that readies it for query integration, prepare the query object, and build a query model from the reference.

```python
# Load existing reference model
scanvi_ref = scvi.model.SCANVI.load("reference_model/")

# Surgery: prepare for query integration
scanvi_ref.freeze_layers()

# Map query data
scvi.model.SCANVI.prepare_query_anndata(adata_query, scanvi_ref)
scanvi_query = scvi.model.SCANVI.load_query_data(adata_query, scanvi_ref)
```

This sequence is the scArches workflow shown by the bio-research plugin's scvi-tools skill in its label transfer reference, part of Anthropic's knowledge-work-plugins repository.